**Q: I've been using Claude Code for a few weeks, and I suspect I'm not telling it enough about what I'm working on. Is rewording my prompts the only lever I have?**

Prompting is one lever, and there is another. In Claude Code, both CLAUDE.md files and prompting habits are ways to give Claude the context it needs. Your prompting habits are how you routinely phrase requests, while CLAUDE.md is a file used to supply Claude with context. If you have only been adjusting your wording, CLAUDE.md is the piece to look at next. Claude Academy points to a guide titled "Giving Claude context" on code.claude.com, which covers the two together.